**Q: How is Claude supposed to tell a real PowerPoint table from a fake one when it fills a pitch deck?**

The pitch-deck skill in Anthropic's financial-services repository, part of the Pitch Agent plugin, gives a recognition test. Anyone who is typing `|` characters, or depending on spaces or tabs to form columns, is producing text and not a table. The skill also requires a check after the fact: once Claude has created any table, it must verify that the result is an actual table object. The methods for that verification are in the skill's reference file `xml-reference.md`, which covers PowerPoint XML patterns for tables, shapes and arrows.